# Decision guide: getting Claude Code on the stable channel

Claude Code ships on two release channels. The `latest` channel carries every release the moment it ships. The `stable` channel runs typically about one week behind and leaves out releases with major regressions. How you request `stable` depends on the platform and the install method.

**macOS, Linux, or WSL, with the native installer.** Hand the channel to the script through `bash -s`:

```bash
curl -fsSL https://claude.ai/install.sh | bash -s stable
```

**Windows PowerShell.** Run the installer as a scriptblock and follow it with the channel:

```powershell
& ([scriptblock]::Create((irm https://claude.ai/install.ps1))) stable
```

**Windows CMD.** Give the channel to `install.cmd`:

```batch
curl -fsSL https://claude.ai/install.cmd -o install.cmd && install.cmd stable && del install.cmd
```

**You need one exact release.** All three native commands accept a version number where `stable` appears. For example, `bash -s 2.1.89` installs 2.1.89 on macOS, Linux, or WSL, and writing `2.1.89` in place of `stable` does the same in the PowerShell and CMD commands.

**You want the Linux package manager to own the install.** Claude Code publishes repositories for apt on Debian and Ubuntu, dnf on Fedora and RHEL, and apk on Alpine Linux. Each offers both `stable` and `latest`, and you select the channel by which repository you register. For these repositories, `stable` fits most users. All of them are signed with the Claude Code release signing key, and you should verify that key before trusting it.